Local sessions in Claude Cowork are, on Pro, Max, and Ultra plans, tasks you started on your computer before October 6. A local session needs the Claude Desktop app to stay open throughout the entire task. If the app was closed or the computer went to sleep, the session may have ended. Sessions in the cloud behave differently and keep running in the background.